Telling the Claude API which workspace a request is for becomes the Java application's job when its API key is a service account or personal key with organization scope. The Anthropic Java SDK lets the application make that selection on individual requests through a per-request option. What is sent is the workspace's ID, and the request header that holds it is named `anthropic-workspace-id`.